Nothing is meant to reach a customer unless the estimator releases it, and the Claude for Manufacturing quoting chain is written around that rule. It stops for a person four times: to send the questions (Gate 1), to confirm whether to bid (Gate 2), to confirm the design (Gate 3), and finally to release the quote. These four approval gates are part of `rfq-to-quote`, the skill that takes a request for quote through to a drafted quote.